**An accepted token allowance can still be far too small**

A request offering 20,000 tokens passes validation, since that is the API minimum, yet the amount is plainly short for several hours of agentic coding. Claude Sonnet 5.6 and other supported models can see the countdown, and facing such a gap they might not attempt the job, might narrow it sharply, or might stop and hand over partial output instead of beginning something unfinishable. This refusal-like pattern traces to an undersized `task_budget`, the beta Messages API setting enabled by `task-budgets-2026-03-13`.